**`--google-cloud-project` and its three companion flags**

`--google-cloud-project`, together with `--google-cloud-workspace-id`, `--google-cloud-location` and `--google-cloud-base-url`, configures the `ant` CLI for Claude Models on Google Cloud (Anthropic managed). On that platform these global flags are used instead of `--workspace-id` and `--base-url`, the second of which is the CLI's general way to override the API base URL.

```text
ant <resource> <action> --google-cloud-project <project> --google-cloud-location <location>
```